# Worked example: giving a Claude Tag Bundle access to a billing API

A team wants sessions that use its Claude Tag Bundle to call an internal service at `api.example.com`. The tool for this is a Bundle credential: a secret that the Bundle holds for an outside service, which Claude Tag adds to a session's requests to that service without handing it to the session. The beta Create Bundle Credential endpoint stores one. This request creates a bearer credential, the type that sends fixed headers, and limits it to paths that start with `/api/v1/`:

```bash
curl https://api.anthropic.com/v1/organizations/claude_tag/bundles/$BUNDLE_ID/credentials \
    -H 'Content-Type: application/json' \
    -H 'anthropic-version: 2026-10-21' \
    -H 'anthropic-beta: experimental-claude-tag-2026-10-21' \
    -H "Authorization: Bearer $ANTHROPIC_API_KEY" \
    -d '{
          "allowed_hosts": ["api.example.com"],
          "auth": {
            "headers": [{"name": "Authorization", "value": "Bearer YOUR_TOKEN"}],
            "type": "bearer"
          },
          "display_name": "Internal billing API",
          "path_prefixes": ["/api/v1/"]
        }'
```

Four headers go with the call: the JSON content type, the version `2026-10-21`, the beta `experimental-claude-tag-2026-10-21`, and the API key as a bearer token. Success is HTTP 200:

```json
{
  "id": "apc_01SvpyRQK3nN6eH9uhRA7n1q",
  "allowed_hosts": ["api.example.com"],
  "auth": {"headers": [{"name": "Authorization"}], "type": "bearer"},
  "bundle_id": "capp_011CZkZjLP1cWxj5EtMmdgbq",
  "created_at": "2026-12-09T18:00:00Z",
  "display_name": "Internal billing API",
  "last_used_at": null,
  "path_prefixes": ["/api/v1/"],
  "read_only": false,
  "type": "bundle_credential",
  "updated_at": "2026-12-09T18:00:00Z"
}
```

The token is absent from the reply, because `auth.headers` lists names only. `last_used_at` is null since the credential has never been sent. The 200 does not prove that the token works, as the secret is not tried against the service.

Later, a colleague tries to add a second credential called "Billing backup" to the same Bundle, with the same host and the same prefix. That call fails with HTTP 409 and `credential_already_exists`: another credential of the Bundle has identical `allowed_hosts` and `path_prefixes`, and a new `display_name` does not change that.